An operations lead has inherited a set of starter company lists that her firm uses for funding research, and she needs to decide how often to check them. The sector seed reference (`sector-seeds.md`) in the S&P Global plugin's funding-digest skill, from the anthropics/financial-services repository, gives guidance on two levels.

First, seeds, the starter companies for a sector, should always be validated as still active and relevant, because companies pivot, merge or shut down. Second, the reference sets a refresh cadence: the seeds should be reviewed quarterly. It singles out AI sector seeds, which change rapidly due to acquisitions and new entrants. Its own exclusions illustrate the turnover, with Adept AI described as largely absorbed by Amazon in 2024 and Convoy as having shut down operations in October 2023.